**Q: I assumed `--config` was how you tell the MCP Inspector where to save servers, but the web UI won't let me edit the list. Bug?**

This is the intended behavior. With `--config <path>`, the MCP Inspector web client treats that file as read-only: it is never written and never seeded, so the server list is not editable.

The list is also locked when you launch with `--server-url <url>` or a positional command, since either gives one ad-hoc server held in memory:

```bash
npx @modelcontextprotocol/inspector node build/index.js
```

For a list you can change, use `--catalog <path>`, which points at an editable file, or run `mcp-inspector --web` to use the default catalog `~/.mcp-inspector/mcp.json`.